Autonomous external red-teaming is a practice Anthropic recommends in its post "Preparing your security program for AI-accelerated offense." An organization points an AI offensive agent at its own perimeter from the outside and gives it no credentials and no access to source code. The agent then does what an attacker would do: it works out what is reachable, fingerprints it, and attempts to chain what it finds into a foothold. Anthropic lists the practice among the ways AI can help directly with reducing and inventorying what an organization exposes.